**The Feed configuration block in regulatory-legal**

`/regulatory-legal:cold-start-interview` is the setup skill of the regulatory-legal plugin in Anthropic's claude-for-legal GitHub repository. Among the things it adds to the plugin's config is a markdown template headed "Feed configuration". The block records free feeds, paid feeds and manual entry, then closes with three settings:

```markdown
**Comment tracking:** [Enabled / Disabled]
**Default comment decision owner:** [name]
**Check cadence:** [daily / weekly]
```

Comment tracking concerns comment deadlines on proposed rules, and the cadence takes one of two values, daily or weekly.